Olivia is opening a bicycle repair shop and wants a business line that can text customers when a bike is ready and also place calls. She expected to spend an afternoon filling in setup screens.

Bird's listing in the Claude marketplace says Claude can handle this in conversation through the Bird plugin. For texting, according to Bird, Claude can buy a phone number, get it verified for texting and register the 10DLC campaign behind it. For voice, Claude can set up a SIP trunk, the connection on which Bird places calls, and prove the caller ID with a real verification call.

Bird sums up the approach this way: "Addresses, numbers, trunks, and the compliance behind them — acquired in conversation." Olivia would connect Bird, sign in and ask Claude for each step, within the permissions her Bird account holds.